While building a small invoice-sorting app on the Claude API, a freelance developer keeps switching from his terminal to a browser, looking up reference pages and pasting paragraphs back into Claude Code.

A built-in plugin covers this copying. Claude Code 2.1.349 (December 16, 2026) added Claude Platform, a plugin that ships with Claude Code and searches the Claude API docs as you build. It was made available on the Pro, Max and Ultra plans, in interactive terminal sessions. Since he has a Max plan and works in the terminal interactively, he meets both conditions once he is on that version, which `claude --version` shows.

A colleague who doesn't want these searches can switch the Claude Platform plugin off from inside a session:

```
/plugin
```